**Q: Our analysts want the Cowork plugins from Anthropic's financial-services repo, but our platform team wants to run the same agents from our own workflow engine. Do we end up maintaining two copies of every prompt?**

No. Every agent in the anthropics/financial-services GitHub repository ships two ways from one definition. Analysts install it as a Claude Cowork plugin, and a platform team deploys it as a Claude Managed Agent template behind its own workflow engine. The templates live in the `managed-agent-cookbooks` folder, where each directory is a deploy manifest. That manifest references the canonical system prompt and skills of the matching plugin, so there is one source of truth. The repository sums it up as "Same agent, same skills — pick your surface."